Before approving an add-on for Claude, a systems administrator at a retail chain wants to see how many separate actions it exposes and what kind they are. The marketplace listing for the Datarails FinanceOS connector gives a full list of 24 tools, and every name starts with one of four prefixes. Twelve begin with get_, six with list_, two with profile_ and four with start_. One example of each:

```
get_currency_rates
list_data_models
profile_numeric_fields
start_aggregation_by_id
```

The prefixes give her a quick map of the connector: fetching, listing, profiling and starting jobs such as aggregations. They match the listing's statement that the connector is read-only and never creates, modifies or deletes financial data in Datarails.